# Decision guide: which organization maintenance call to use in the Anthropic Python SDK

Each answer below names a method under `client.beta.organization`, a beta part of the Anthropic Python SDK, along with its endpoint and return type.

**Do you need a new telemetry destination, or a change to an existing one?**
For a new one, use `telemetry_destinations.create(**params)`, which is POST /v1/organizations/telemetry_destinations. For a change, use `telemetry_destinations.update(destination_id, **params)`, also a POST, sent to /v1/organizations/telemetry_destinations/{destination_id}. To read one without changing it, `retrieve(destination_id)` sends GET to that path. All three produce a `BetaTelemetryDestination`.

**Do you want every destination at once?**
`telemetry_destinations.list(**params)` calls GET /v1/organizations/telemetry_destinations and returns a `SyncPageCursor[BetaTelemetryDestination]`.

**Are you testing a destination?**
That job belongs to `telemetry_destinations.test(destination_id)`. It takes only the ID, calls POST /v1/organizations/telemetry_destinations/{destination_id}/test, and answers with a `BetaTelemetryDestinationTestResponse`.

**Is a destination no longer wanted?**
Use `telemetry_destinations.delete(destination_id)`. The request is DELETE /v1/organizations/telemetry_destinations/{destination_id}, and the result is a `BetaDeletedTelemetryDestination`.

**Does a webhook endpoint need its signing secret regenerated?**
`webhooks.regenerate_signing_secret(webhook_endpoint_id)` does this. It posts to /v1/organizations/webhooks/{webhook_endpoint_id}/regenerate_signing_secret and returns a `BetaOrganizationWebhookEndpointSigningSecret`.

**Are you looking up connector request blocks?**
For one block, pass its `directory_connector_id` to `connector_request_blocks.retrieve(directory_connector_id, **params)`. This reads GET /v1/organizations/connector_request_blocks/{directory_connector_id} and returns a `BetaConnectorRequestBlock`. For the collection, `connector_request_blocks.list(**params)` reads GET /v1/organizations/connector_request_blocks and returns a `SyncPageCursor[BetaConnectorRequestBlock]`.

```python
org = client.beta.organization

all_destinations = org.telemetry_destinations.list()
check = org.telemetry_destinations.test(destination_id)
all_blocks = org.connector_request_blocks.list()
```